`goal` is the field in a hillclimb `_state.json` that states what the loop is optimizing in a Claude-powered app's eval. It records the target metric or perf field, the direction of improvement, and the metrics that must hold. Because of it, `best` is picked against the goal and not blindly against the report's headline metric.

```json
"goal": {"target": "pass", "direction": "higher", "hold": ["cost_usd"]}
```